**When is it safe to forget a tool call in Claude Managed Agents?**

Anthropic's TypeScript reference custom tool loop marks a call closed when its result event arrives, and each kind names the call in a different field: `user.custom_tool_result` uses `custom_tool_use_id`, `agent.tool_result` uses `tool_use_id`, and `agent.mcp_tool_result` uses `mcp_tool_use_id`.

Results alone aren't sufficient. If the server closes a subagent's call, your stream may carry only the thread's status. So the loop also deletes every call with a matching `session_thread_id` on `session.thread_status_terminated`, and on a `session.thread_status_idle` whose stop reason isn't `requires_action`:

```typescript
case "session.thread_status_idle":
  if (event.stop_reason.type !== "requires_action") dropThread(event.session_thread_id);
  break;
```

`dropThread` performs that deletion. On `session.status_terminated` or `session.deleted`, all tracked calls are cleared.